**How much does the security-guidance plugin look at after each Claude Code reply? Only files touched by the edit tools?**

It looks at more than that. A turn is one round in which you send a message and Claude works and replies. When a turn ends, the Claude Code security-guidance plugin computes a git diff of everything that changed in the working tree during it, whether the change came from Claude's edit tools, a Bash command, or a subagent. That diff goes to a separate Claude review focused on security.

Two caps apply: the review covers up to 30 changed files per turn, and it fires at most three times in a row before control returns to you. It needs a git repository and skips silently outside one.